`artifact_type` tells which kind of Artifact an entry is in the Claude Compliance API's `GET /v1/compliance/apps/code/artifacts` results. The value `code` means a page or site not made from an Artifact type, whichever Claude product it came from (for example Claude Code, chat or Cowork). Built-in types are `claude_docs` (Claude Docs), `claude_slides` (Slides), `claude_design` (Design), `claude_design_systems` (a design system), `claude_motion` (Motion), `claude_dashboards` (Dashboards) and `claude_sheets` (Claude Sheets). `other` marks a built-in type that the list does not name yet.